Members of a climbing gym message its app assistant with things like "morning!" or "open on Sunday?", and even these take a while before any text appears. The usage report also shows more tokens per message than the developer planned for. The assistant uses Claude Fable 5.2 on the Claude API with default settings.

The cause is the `effort` level, which sets how much the model thinks. The default for Claude Fable 5.2 on the Claude API is `high`, and at `high` and above the model thinks before almost every reply, even a reply to a greeting.

Use a lower effort for those basic turns. `low` suits quick back-and-forth, and `medium` suits chat. Be aware that setting a new top-level `effort` value on the next request of a conversation can invalidate cached messages. Per-message effort (beta) keeps the prompt cache on platforms where it's available.